Two fields stall the developer of a crossword-clue tool for regional newspapers: how much her billing server should be allowed to do, and who its signed tokens are addressed to.

Both belong to the federation rule of the operator service account in Linked billing, a Claude Platform beta. The rule lets the back end call the Claude API as that non-human account.

* **Scope:** The default, `workspace:developer`, stays. The back end needs it to create user profiles, to check whether customers are linked, and to unlink them. `org:admin` covers the whole Admin API and shouldn't be added.
* **Audience:** Left blank, it usually differs from the **Expected audience** shown on the app's **Client authentication** tab, the value required in client assertions sent to `auth.claude.com`. When the two differ, her back end needs two JWTs.